Availability of fallback credit, which bills a post-refusal retry on another Claude model at cache read prices, is beta on every platform that offers it: the Claude API, Amazon Bedrock, Amazon Bedrock (bedrock-runtime), Claude Platform on AWS, Claude Models on Google Cloud (Anthropic managed), Claude Models on Google Cloud (Google managed) and Microsoft Foundry. The beta header is `fallback-credit-2026-07-01`. One platform difference concerns the credit token that a refusal carries. Amazon Bedrock and the Google managed offering have no workspaces, so there the token is bound to the caller identity.